Landing on a personal account page when trying to open the organization admin portal in Claude for Government is the expected behavior for someone who holds the standard User role, since those users are redirected there. To reach the portal through their role in the organization, a member has to be either an Owner or a Primary Owner.